The install script at `https://platform.claude.com/install/ant.sh` sets up the latest version of `ant`, the Claude Platform CLI, on macOS, Linux or Windows Subsystem for Linux (WSL). Fetch it with curl and pipe it to the shell:

```bash
curl -fsSL https://platform.claude.com/install/ant.sh | sh
```

macOS also has a Homebrew route:

```bash
brew install anthropics/tap/ant
```

Both methods provide the latest version, which a sign-in with the `org:admin` scope to a Claude Console organization requires.